**We're a biotech ready to try Claude. Which products does Anthropic suggest we start with, and is one aimed at engineering work?**

Anthropic's Enterprise AI Transformation Guide for Life Sciences names three ways to access Claude: Claude for Microsoft 365, Claude Cowork and Claude Code. Of these, Claude Code gets a second, specific recommendation. Anthropic suggests exploring it to accelerate scientific and regulatory engineering workflows, so it is the one to look at for engineering work in either area. Alongside the products, the guide suggests contacting Anthropic's Sales team to discuss use cases and implementation strategy, and reviewing the enterprise documentation and safety guidelines at docs.anthropic.com and the Trust Center.